**Worked example: one week of planning in a single Claude conversation**

Dana leads a small team and uses Claude artifacts, which are items such as docs and trackers that Claude builds from a chat. What she can make and share depends on her plan.

*Before the week starts.* Dana gives Claude her rough notes and writes: "Here are my notes for next week. Add them to a doc my team can edit. Include what's due, who owns what, and flag anything that carried over from last week." Claude creates the doc right beside the conversation.

*A second artifact.* The doc lists priorities, but Dana also wants a place to mark progress. She stays in the same conversation, because Claude can create additional artifacts there, and asks: "Build a tracker from this doc with checkboxes for each priority. Make sure the check marks update and save so the whole team sees the same list, even after closing." Her request names the behavior she wants, which is one saved list that is the same for everyone.

*A refinement.* The first version of the tracker is not final. Dana can keep changing both the tracker and how it works by asking in chat, so she writes: "Add color-coded status labels to any task that's slipping or overdue." When the tracker is ready, she adds her teammates.

*At the end of the week.* Dana goes back to the shared tracker and asks Claude, "What did the team get done this week?" Claude answers with a summary.